When false positives pile up, people start ignoring every alert, which is why metric alerts should be reviewed and tuned regularly. Three other practices go with that one: skip alerts on anything the team cannot act on, name an owner who responds whenever a given alert fires, and assign fitting severity levels instead of marking everything P0. Together these four practices form the alert hygiene guidance in the metrics-review skill, part of Anthropic's product-management plugin.